**Q:** `example.com/blog` was accepted in my `web_search` allow-list. Same string in the `web_fetch` list fails. Bug? This is Claude Managed Agents, `agent_toolset_20260401`.

**A:** That difference is intended. Domain entries for `web_fetch` cannot include a path, so use `example.com` there. Entries for `web_search` may end in a path suffix, provided it contains no spaces and none of `?`, `#`, `$`, `,`, `|`, `^` or `!`. The search provider matches that suffix as a URL pattern, which is why plain hostnames are the preferred form for search as well.

```json
"configs": [
  { "type": "web_search", "name": "web_search", "enabled": true,
    "allowed_domains": ["example.com/blog"] },
  { "type": "web_fetch", "name": "web_fetch", "enabled": true,
    "allowed_domains": ["example.com"] }
]
```